Every model call from a self-hosted Claude Managed Agents server fails if your own proxy or gateway rejects a particular request-body field that the server includes. That field is `metadata.user_id`, sent on calls to the Claude API, Microsoft Foundry, and gateways accepting the same requests as the Claude API, so it has to be accepted there. When a gateway or proxy forwards the call to a further provider, that provider can receive the field too.